**Forward proxy verification for a Claude Enterprise MCP tunnel: two stages**

Verification of a Claude Enterprise MCP tunnel that reaches Anthropic through an HTTP forward proxy runs in two stages. Stage one searches the log of the tunnel client, the tunnel stack component that connects to Anthropic, for two strings: `relay authenticated` and `at capacity`. The first should appear and list your route names, and the second should be absent. Stage two tests the tunnel with a tool call. Helm and Docker Compose installs both follow this order.